A hotel booking site written in PHP asks Claude to draft replies to guest reviews. The developer put `'timeout' => 5.0` in the client's options, yet slow calls keep running well past five seconds.

The Claude API PHP SDK does not enforce the `'timeout'` entry in `requestOptions:`, so setting it alone changes nothing. The limit has to live on the HTTP client that sends the requests, which is handed to the SDK through the `'transporter'` option. With Guzzle it looks like this:

```php
use Anthropic\Client;
use GuzzleHttp\Client as GuzzleClient;

$client = new Client(requestOptions: [
    'transporter' => new GuzzleClient(['timeout' => 5.0]),  // seconds
    'maxRetries' => 2,  // the default
]);
```

Guzzle's `'timeout'` value is in seconds. An attempt that times out is retried, so the five seconds bound each attempt and the full call can last longer.